Allowlisting is the preferred way to limit what the Claude API bash tool may execute, since a blocklist misses every command its author did not foresee. The bash tool has Claude request shell commands that your application runs. Anthropic's Python example accepts a command only when its first token is one of nine names:

```python
ALLOWED_COMMANDS = {"ls", "cat", "echo", "pwd", "grep", "find", "wc", "head", "tail"}
```

The check is a tripwire and not an enforcement boundary. Keep the session inside a container or a virtual machine even with the allowlist in place.